Masjidbox is both the name of a plugin in the Claude marketplace and the name of its maker. The plugin appears in two categories, Faith and Reference docs. Its developer tier is Verified, a label that the marketplace explains this way: "Verified plugins come from developers whose identity Anthropic has verified."